**An order of work before submitting**

Tomás teaches chemistry and wrote a plugin that drafts lab worksheets. It is his first time publishing one, and his own plan amounts to rereading every file and hoping for the best.

The Claude plugin directory has a three-step routine for checking a plugin before submission:

1. Optionally, check it on his machine with Claude Code, Anthropic's command-line coding tool, to catch syntax and schema errors before pushing:

```bash
claude plugin validate ./your-plugin
```

2. Select **Validate** in the developer portal at claude.ai/directory/manage, which runs every directory check against the repository.
3. Read the report, fix every finding marked **Blocking**, and then submit.

Tomás can skip the first step if he doesn't have Claude Code installed. The portal is open only to people who can submit, so otherwise he would ask someone who can to run **Validate**.